If a batch submission to the first-party Claude API grows to 300 MB, it is rejected with a 413 `request_too_large` error, because 256 MB is the most that the Message Batches API accepts in one request. A 300 MB upload would fit elsewhere: one endpoint family takes requests as large as 500 MB, more than any other on the first-party API, and returns the same 413 error beyond that. That family is the Files API (`POST /v1/files`).